**Availability of Resumable Messages by platform**

Every platform that carries Resumable Messages, the feature that finishes a paused Claude response in a later request, offers it in beta:

- Claude API
- Claude Platform on AWS
- Claude Models on Google Cloud (Anthropic managed)
- Claude Models on Google Cloud (Google managed)
- Microsoft Foundry
- Amazon Bedrock, except in AWS GovCloud
- Amazon Bedrock (bedrock-runtime), through InvokeModel only and not Converse, also excluding AWS GovCloud